A high school chemistry teacher named Owen hands his AI assistant the same request each time: "Make something for the unit on moles." Sometimes he gets a worksheet, sometimes a quiz, and rarely the thing his class needed.

The missing step is what Claude Academy's AI Fluency for Educators course calls Delegation, the first of its 4Ds (Delegation, Description, Discernment, Diligence). For material creation, Delegation means understanding which materials you need and why, drawing on your problem awareness and your platform understanding. Before typing a request, Owen should decide whether the unit calls for slides, a revision guide, a class activity or a quiz, and what purpose it serves. Lesson 4 of the course also states that different materials require different delegation strategies, so Owen should reconsider his approach for each material rather than reuse one request.